**Q: Honestly, chaining Claude requests looks like a lot of extra plumbing. Is it worth the effort, and should I do it for everything?**

Chaining, which means breaking a task into focused requests that run in sequence, might seem like extra work. It often produces better results than cramming everything into a single prompt, because Claude can concentrate on one specific task at a time.

Whether to use it depends on the task. The key is recognizing when a task is complex enough to benefit from being broken into focused, sequential steps. A job with multiple requirements is a good candidate, and so is a long prompt in which Claude consistently ignores some of your constraints.